`mcpName` is the property in `package.json` that serves as the ownership-verification marker for npm packages in the MCP Registry, the preview service that hosts Model Context Protocol (MCP) server metadata. Its value must match the `name` property in `server.json`. For a server whose `server.json` has the name `io.github.my-username/weather`, the `package.json` includes this property:

```json
"mcpName": "io.github.my-username/weather"
```

Check `mcpName` when publishing an npm-based server fails with "Registry validation failed for package". PyPI and NuGet packages use a README marker instead.